A database migration agent can work for a long stretch, so its developer once added a counter: after every three tool calls, the loop makes the model stop and report what it is doing. That workaround was written for Claude Opus 4.5, and the team is now adopting Claude Opus 5.6.

The counter can go. Claude Opus 5.6 writes its own progress updates during long agentic tasks, meaning tasks where it works through many steps with tools. Code from Claude Opus 4.6, 4.5 or 4.1 that forces status messages on a schedule should prompt for progress updates instead.

For the migration agent, the developer removes the three-call rule from the loop and asks for updates in the prompt. An instruction might say to report when each table has been moved.